**The `identity:` entry and self-hosted Agent Proxy updates**

An `identity:` entry in the secrets file of Claude Code's self-hosted Agent Proxy needs attention before any upgrade. With that entry present, a newer proxy version can allow cloud calls that the current version refuses, including AWS writes and secret reads. Before updating in place or setting up a new proxy, do three things:

- Limit the entry's hosts to what the proxy and sessions need.
- Limit the grants of the proxy's cloud identity in the same way.
- Set the variable that blocks dangerous cloud calls.